`requires_action` on an `idle` Claude Managed Agents (beta) session means that something, such as a tool call from a workflow run's thread, is waiting on the client. In this state a `user.message` returns 400, so the waiting calls have to be answered before the message is sent. Async tools are the exception: with them, the `user.message` is usually accepted.